**For the 12-week part of the Frontier Deployed Engineer Residency, residents work on a deployment at their own company, right? Not another simulation?**

Right. The simulated enterprise belongs to the 4-day intensive that opens Anthropic's Frontier Deployed Engineer Residency. After it, residents spend 12 weeks leading a Claude deployment at their own organization. They don't do this in isolation: the stage includes cohort-based mentorship and support from Anthropic engineers. The Residency is part of Claude Frontier Academy, whose programs run in small cohorts with peers from other leading organizations. Once the 12 weeks are over, residents move on to a final practical assessment.